Attaching a license review memo to an engineering ticket outside the privilege circle counts as external delivery, and the work-product header at the top of the memo has to be removed before any such delivery. The caution exists because the memo and the dependency list behind it may be privileged, confidential or both, so circulation should stay inside the privilege circle. This handling rule is set by `/oss-review`, the open source compliance skill in the ip-legal plugin of Anthropic's claude-for-legal repository.